**"Copy error for support" and "Copy link for your admin"**

These two options in Claude for Outlook help you escalate when "Couldn't connect to Microsoft Graph" remains on the setup screen after you select Retry. Ask your Microsoft 365 administrator whether they have completed Microsoft Graph consent, the one-time tenant-wide grant that lets the add-in read mail and calendar data. If the screen offers "Copy error for support", pass the copied text to the administrator. If it offers "Copy link for your admin", pass along the link.